**Q: I'm scoping a browser app and I'm new to Zoom's developer tools. What does the Zoom Video SDK for Web give me beyond a camera feed?**

The Zoom Video SDK for Web is a JavaScript library, and the `video-sdk/web` skill in the Zoom plugin for Claude lists these capabilities:

- Session management, for joining and leaving Video SDK sessions
- Starting and stopping the camera and microphone
- Sharing screens or browser tabs
- Cloud recording to Zoom cloud
- Live streaming to RTMP endpoints
- In-session chat
- A command channel for custom command messaging
- Live transcription, meaning real-time speech-to-text
- Subsessions, which support breakout rooms
- A collaborative whiteboard
- Virtual backgrounds, either blur or a custom image